**What do I create in Notion before connecting it to Claude Tag?**

*I'm new to this. What do I have to make on the Notion side, and will Claude see the whole workspace once I paste the key in?*

Create an internal integration in Notion. Its secret is the credential that the Claude Tag Notion connector uses. Pasting the secret doesn't open the whole workspace: you have to share the specific pages or databases Claude should read with that integration, and nothing is reachable until it's shared. If Claude can't find a page, check whether that page was shared with the integration. Notion's guide to creating the credential is at https://developers.notion.com/docs/create-a-notion-integration.